**Conditions for safely caching MCP lists**

Clients can cache Model Context Protocol (MCP) list results, such as `tools/list`, when the results depend on nothing but the server deployment and the authenticated principal. They then need an explicit cue to invalidate the cache. Per-session variation would break this scheme, which is why SEP-2567 (created 2026-03-11) points to session removal as the step that makes it safe. The cue itself, a TTL advertised by the server together with `notifications/*/list_changed`, is specified in SEP-2549.